Some findings from Code Review, the pull request review feature of Claude Code, point at a specific line yet never become inline comments. They are still attached to the code in question, in the form of annotations on the affected lines. So if the **Claude Code Review** check run reports issues and no inline comments are visible, scan for those annotations in the GitHub pull request's **Files changed** tab.